Every Monday, an on-call analyst at a game-dialogue writing platform works through a queue of safety reviews and answers each one. Replies go through for most items, but the one concerning a particular game studio comes back with a 403 error.

The platform offers Enterprise Frontier Safeguards (EFS) on Claude Platform, and these reviews are called Safety Cases. Faced with a 403 error on a response, the analyst should find out who reviews that Safety Case. If the studio reviews it from its own bucket, the response belongs to the studio, and the platform leaves it to them.

In that situation the analyst has nothing to submit. The item can come off the platform's queue, and the studio handles the response.